**New to this codebase, and I've been asked to upgrade it from Claude Fable 5 to Claude Fable 5.2. Do I need to redo our token budgeting?**

The inputs to that budgeting stay put. Claude Fable 5.2 matches Claude Fable 5 in API surface, context window, output limits and tokenizer. Adaptive thinking, where the model decides when and how much to think, is always on in both. Change the model ID like this in Python:

```python
model = "claude-fable-5"  # Before
model = "claude-fable-5-2"  # After
```

There are still breaking changes to check. For example, forced tool choice returns a 400 error on Claude Fable 5.2, and editing earlier turns invalidates thinking blocks.